Three developers share a Go prototype of a language-learning chat app. Each of them pastes a personal Claude API key into `main.go` to run it on a laptop, then has to remember to take it out before committing.

The Anthropic Go SDK makes that routine unnecessary. A client created with no arguments finds credentials in the environment:

```go
import "github.com/anthropics/anthropic-sdk-go/v2"

client := anthropic.NewClient()
```

It can resolve any of three things: the `ANTHROPIC_API_KEY` environment variable, the `ANTHROPIC_AUTH_TOKEN` environment variable, or a profile created by running `ant auth login`. This no-argument form is the preferred one for local development, and a key should not be hardcoded.

With this change, all three teammates run identical code. One might set `ANTHROPIC_API_KEY` in her shell while another relies on an `ant auth login` profile, and `main.go` contains no key at all.